**Q: I sell on Etsy and someone mentioned a Claude plugin for listing SEO. What does it actually do?**

You're probably thinking of SEO Optimize Listing for Etsy, a plugin listed in the Claude marketplace. Its purpose is to optimize an Etsy listing for search (SEO stands for search engine optimization). The marketplace listing describes four kinds of work. It checks the listing's SEO. It writes a clear title and 13 tags, drawing on keyword data. It improves the description. And it sets the right category and attributes for the item. So it covers both the diagnosis of a listing and the rewriting of its title, tags, description and item details.